**Why long coding turns get cut off**

A Claude Opus 5.6 coding agent whose long turns stop early may be running out of token allowance because of thinking the application never sees. Unreturned thinking still counts toward the limit. Anthropic's recommendation for agentic coding is a streamed response with the limit at 128,000. That value goes in `max_tokens`, written `MaxTokens` in C# and Go and `maxTokens` in Java and PHP.